idealista, in its Claude marketplace listing, says that connecting it with Claude gives access to "the largest selection of property listings in Spain, Italy, Portugal and France (beta)." France is the one country of the four marked as beta. The listing states that this access includes photos, property descriptions and idealista maps, and that it is combined with Claude's conversational capabilities. The description of the selection as the largest is idealista's own claim.